An email invitation to a Claude artifact (in beta) requires the invitee to have a Claude account under the exact address you invited. Without one, they must create an account with that address before the artifact opens. Claude won't tell you whether the person already has an account. If the invitation email never arrived because no account existed yet, ask them to create one with that address, then remove the invitation and invite them again.